**One object that polls, prepares and serves managed agent sessions (Python)**

Serving a self-hosted environment for a managed agent involves several jobs: polling for work, preparing a working directory and skills for every session, executing tools locally, and keeping the claimed work item alive until the session finishes. The Anthropic Python SDK bundles all of them in one async-only beta object, the `EnvironmentWorker`. You obtain it by calling `client.beta.environments.work.worker(...)` on an `AsyncAnthropic` client. Because its default toolset includes `bash`, which runs unrestricted commands on the host, run it inside a container or another isolation boundary you control.